Haruka maintains the support assistant for a small travel booking company, and every time a new language model comes out, her manager asks whether the team should switch. She has no confident answer, because she does not know how to tell which model handles her company's actual customer questions better.

Anthropic's Code with Claude session on picking the right model addresses this problem. It covers hands-on techniques for testing models and comparing them against a developer's own use case, which for Haruka means the questions her assistant really receives. The stated purpose is to let a developer make a confident call each time a new release ships, so the techniques are meant to be reused at every release. Haruka can find the session page at https://claude.com/code-with-claude/session/tyo-picking-the-right-model.